**`TokenBroker.getToken()`**

`getToken()` on the `TokenBroker` class, in the Zoom plugin's distributed meeting fallback reference, hands out a cached Zoom access token and refreshes it under a distributed lock. The token cached at `zoom:s2s-token` is returned when more than 60 seconds remain. Otherwise the method acquires `zoom:s2s-token:refresh` with a 10,000 ms TTL (time to live) before fetching a fresh token, and releases that lock in a `finally` block.

```ts
const cached = await this.cache.get('zoom:s2s-token');
const now = Date.now();
if (cached && cached.expiresAtMs - now > 60_000) {
  return cached.accessToken;
}

const gotLock = await this.lock.acquire('zoom:s2s-token:refresh', 10_000);
```